A pricing consultant for software companies is asked what happens to subscriptions when the buyer is a piece of software acting for someone, and she wants a view from a company preparing for that.

Nacho Marcos, Head of Enterprise Platform and Monetization at the AI creative platform Magnific, has given one. "Agents arrive with a brief and a budget," he said. "We want Magnific to be among the first creative platforms they pay for directly, with a plan ready for whoever comes back every day."

His statement sets out two aims: agents paying Magnific directly, and a plan on offer for daily returning users. It is tied to work Magnific said it was doing with Stripe to add agentic payments to its MCP server through the Machine Payments Protocol, an open standard that lets agents pay for services themselves.